The nightly build at a translation-memory vendor includes a step that checks the company's Amazon S3 bucket registration with Anthropic. It passed on the day an engineer pasted a token into the pipeline's secrets. Now it returns a 401 error.

The step calls the Admin API for customer-owned storage, the Enterprise Frontier Safeguards feature (in beta) that keeps a workspace's Sealed Safety Data in your own bucket. Each of these setup requests authenticates with an access token that has the `org:admin` scope, and the account behind the token must hold the admin role.

Such a token is short-lived, so a value stored once won't keep working. When a request comes back with a 401 error, get a new token. The replacement has to meet the same two conditions: `org:admin` scope, and an owning account with the admin role.